**Closing a matter clears it out of the log and removes its folder, correct?**

That's mistaken. Deleting matters is listed among the things that the matter-close skill does not do. In the litigation-legal plugin of Anthropic's claude-for-legal repository, a closed matter keeps its row in `_log.yaml`, the matter log, and its files stay on disk. The skill's reason is that closed matters are "the training set for the portfolio's judgment." It treats an outcome as data that calibrates the risk framework for future matters. The practical effect of closing is that the row is marked `status: closed`, and the `/portfolio-status` command filters the matter out of active rollups while the record remains available.